The Claude Code error `Can't read .mcp.json: it isn't a regular file or is larger than 2097152 bytes` names two conditions under which the MCP server configuration file `.mcp.json` is unreadable. Either the path is something other than a regular file, or the file's size exceeds 2097152 bytes. One of the two conditions is enough to produce the message.